To call a freshly deployed Claude model on Microsoft Foundry with API key authentication, you need a secret and an address. Treat the secret with care: whoever obtains it can send Claude requests through your Foundry resource, so it stays private and out of your repositories. Both values are in the new Foundry portal under **Build** > **Models**. Open the deployment's **Details** tab, where the secret is labeled **Key** and the address **Target URI**.